The on-call editor at a news-monitoring service gets three alerts about a declined request, yet the logs suggest the user asked only once. The service is built on Claude Managed Agents, its sessions use async tools, and it sends an alert whenever a `session.status_idle` event carries a refusal, the signal that a safety classifier declined a request.

The alert logic assumes that every such event is a fresh decline. With async tools in Claude Managed Agents, that assumption fails: later idle events can repeat a refusal that was already reported. Three events showing `refusal` may describe one refused turn.

Detection itself stays the same, with `stop_reason.type` or `stop_details.type` equal to `refusal`. What needs changing is the step after it. Alerts, counters and retries should allow for repeats before acting again. Anthropic's "Script and thread rules for async tools" gives the rules that the developer should follow when writing that logic.